**I flipped the Compliance API toggle and retried straight away. Claude Platform on AWS still returns the 400. What did I miss?**

Probably the wait. The 400 error `Compliance API is not enabled for this organization` from the Activity Feed means the Compliance API is off, and the fix has three steps:

1. Turn on the **Compliance API** toggle on the Compliance page of the Claude Console, at platform.claude.com/data-controls/compliance.
2. Wait about 1 minute.
3. Send the Activity Feed request to `/v1/compliance/activities` again.

You appear to have skipped the second step. Once the request returns a list, even an empty one, the Compliance API is on. Using the toggle requires your IAM principal to have `aws-external-anthropic:UpdateComplianceSettings` on `Resource: "*"`.